**Q: New to Claude Code plugins here. I ran `claude plugin eval init` and it quit right away, saying "`plugin eval` is currently in early access". How do I sign up for the early access?**

The fix is an update. That message means your Claude Code build is older than v2.1.269, the first version where the command is generally available. On an older build, `claude plugin eval` and `claude plugin eval init` exit with code 1 and print the message before doing anything.

Check your version and update:

```bash
claude --version
claude update
```

Then run the command again in a fresh session. A similar message, "`plugin eval` is currently unavailable", has a different cause: Anthropic has switched the command off server-side.